`f.downloadable` is the check that belongs at the top of a download loop for Claude Managed Agents (beta) session files in Python. A listing from `client.beta.files.list` with `scope_id=session.id` covers the agent's outputs and also the files you mounted into the session. When the attribute is false, the loop moves on to the next entry without calling `download`.

```python
files = client.beta.files.list(
    scope_id=session.id,
    betas=["managed-agents-2026-04-01"],
)
for f in files.data:
    if not f.downloadable:
        continue
    file_content = client.beta.files.download(f.id)
```